**Readable reasoning on most replies, none on a few**

Diego runs a research assistant for a chemistry teaching lab, built on the Claude API. A side panel shows the reasoning behind each of Claude's answers. Usually it fills with readable text, but now and then there is nothing legible to show, and he suspects a bug in his parser.

His app uses extended thinking, Claude's feature for reasoning before the final response, and what he is seeing is a redacted thinking block. With extended thinking enabled, Claude sometimes returns this block instead of readable reasoning text. It happens when Claude's thinking process gets flagged by internal safety systems.

The redacted block contains the actual thinking in encrypted form, which is why the panel can't display it. Diego should treat it as an expected case that his code handles gracefully without crashing, and he can still pass the complete message back to Claude later.